Calling the Anthropic API from a Jupyter notebook, as taught in Claude Academy's "Building with the Claude API" course, starts with two dependencies: a Python SDK that sends requests to Claude and a package that loads environment variables from a `.env` file. The course holds the SDK below version 1 because newer releases reject settings that its later lessons use. The packages are `anthropic` and `python-dotenv`, and one notebook command installs both with the version pin in place:

```bash
%pip install "anthropic<1" python-dotenv
```